**Three progressive disclosure patterns for Agent Skills**

Progressive disclosure means that an Agent Skill's main file, `SKILL.md`, works as an overview and points to further files that Claude opens only when a task requires them. Anthropic describes three patterns for it. A high-level guide with references pairs a quick start with links to fuller guides. Domain-specific organization gives each subject area its own file. Conditional details shows basic content and links to advanced content. All three rely on links out of `SKILL.md`.